Before a new user answers any setup question, they need to know whether the plugin suits their work and to choose between a quick and a full setup. A "fork-first" preamble, held to 3-4 short lines, does this job in the privacy-legal plugin of anthropics/claude-for-legal. It names the audience as people running a privacy program, covering privacy impact assessments, data processing agreement reviews, responses to data subject access requests and regulatory gap analysis, and it sends everyone else to `/legal-builder-hub:related-skills-surfacer`. The instruction to show it first, and to wait for the user's pick, comes from the plugin's cold-start-interview skill.